**Worked example: three lookups in the Zoom plugin's repository list**

Suppose a developer is using the partner-built Zoom plugin from Anthropic's knowledge-work-plugins repository on GitHub and has three questions about official Zoom code. All three can be answered from one reference file in the plugin:

```
skills/general/references/community-repos.md
```

This file curates repositories published by Zoom under github.com/zoom and arranges them by product or SDK, with headings such as Zoom Apps SDK, RTMS, Team Chat & Chatbots, Cobrowse SDK, and Tooling & Utilities.

**First lookup: starting a Cobrowse SDK project.** The Cobrowse SDK heading has exactly two official samples. The developer begins with `CobrowseSDK-Quickstart`, which is the quickstart, and turns to `cobrowsesdk-auth-endpoint-sample` to see how JWTs for Cobrowse are generated.

**Second lookup: checking a connection.** Under Tooling & Utilities there is only one official tool. It is `probesdk-web`, and its listed job is to test device, network and server connection.

**Third lookup: trying Real-Time Media Streams.** The RTMS heading covers Zoom's Real-Time Media Streams, and three of its entries suit someone who is getting started. The official RTMS sample apps are in `rtms-samples`, a quickstart for Node.js is in `rtms-quickstart-js`, and a developer preview hello world is in `rtms-developer-preview-js`. If the developer writes Node.js, the quickstart matches directly.

The developer ends with six repository names drawn from three headings: two for Cobrowse, one for connection testing and three for RTMS.